**Q: Can a beta user or assistant message carry `ClearAt` or `OutputConfig` in the current Claude SDKs for C# and Go?**

Not in C# v13 or Go v2. Both versions split `BetaMessageParam` into one type per role, and these two members belong to the system type, `BetaSystemMessageParam`. In C# v13 they exist on that class only. In Go v2 they moved there from `BetaMessageParam`, which is now a union whose `OfSystem` field holds the system message.

Go code has a rename to handle as well. The type formerly called `BetaMessageParamClearAt`, along with its constants, now has names starting with `BetaSystemMessageParamClearAt`. Update those identifiers at the same time that you move the fields onto the system message.